**Q: We're enforcing SSO for Claude, and some teams won't be assigned to the app. Since their accounts aren't deleted, they can grab old chats afterward, right?**

They should do it beforehand. If single sign-on (SSO) will be enforced for your Claude organization, advise employees who won't be added to the SSO application to save or export their conversation history ahead of the change. You're right that the accounts aren't deleted. However, once "Require SSO for Claude" is enabled, their existing Free, Pro, Team, Max or Ultra accounts on your verified domain become inaccessible, because these users can't log in via SSO. Include the export advice when you notify employees, along with a clear timeline for the change.